`id`, `display_name`, `max_input_tokens`, `max_tokens` and `capabilities` are the fields on a model object from the Claude Models API. In order, they hold the model ID, its readable name, the context window, the maximum output tokens and the nested feature data. The Anthropic Python SDK exposes them as attributes, and the raw JSON response uses the same words as keys. Below, `client` is a Python SDK client instance.

```python
m = client.models.retrieve("claude-opus-4-8")
m.id                # "claude-opus-4-8"
m.display_name      # "Claude Opus 4.8"
m.max_input_tokens
m.max_tokens
m.capabilities      # typed object, or None
```